Roughly one-third of the sky had never been observed in ultraviolet, and each existing survey covered only a portion of it. Merging and calibrating those surveys, and then predicting the unobserved remainder, produced the first full-sky ultraviolet map in several days rather than the weeks manual work would take. Anthropic credited this astrophysics result to Claude Science in its December 15, 2026 announcement.